In Anthropic's knowledge-wiki quickstart, the dynamic workflow that builds the wiki is authored by the lead agent, working from one message that gives the goal and names the agents. To let the user see what that workflow was, the notebook goes back to the lead agent after the run, has it print the workflow, and shows the result next to the Managed Agents platform's records. The notebook, part of `managed-agents/knowledge-wiki` in anthropics/claude-quickstarts, calls this step "Check what ran".